**We left `OTEL_LOG_MANAGED_SETTINGS` off, so I assumed Claude Code can't tell our telemetry when a policy value changes. Right?**

That assumption is wrong. The `OTEL_LOG_MANAGED_SETTINGS` variable controls whether the redacted settings and their digest appear in the `claude_code.managed_settings_resolved` OpenTelemetry event. It doesn't control whether a change is reported. When a managed setting's value changes mid-session, Claude Code counts that as a difference and sends an event with `managed_settings.trigger` set to `"change"`, even with the variable off.

The reverse rule also holds: a `change` event goes out only when some attribute differs from the last such event Claude Code sent, so identical state doesn't produce repeats. The event requires Claude Code v2.1.274 or later.